A technical writer gave her Claude Code docs-checking helper a perfectly valid token count so that it would compact sooner, yet it behaves exactly as before.

The setting she used is `autoCompactWindow`, a subagent frontmatter field in Claude Code v2.1.296 or later that accepts `100000` tokens or more. When a value in that range produces no change, there are two causes to check.

First, the value may not be below the auto-compact window that the subagent would otherwise inherit. To make the subagent compact earlier, she has to pick a number under that inherited window.

Second, she may be running the whole session as this subagent, through the `--agent` flag or the `agent` setting. The field has no effect in that case, and she has to set the session's own auto-compact window instead. Since she launches Claude Code with `--agent` every morning, the second cause explains her result.